Priya writes technical docs and has a script that puts a header above each of Claude's replies in Claude Code. She assumed every call would bring one paragraph, but sometimes she gets a few lines and sometimes many, and her header lands in the wrong places.

Her script is a MessageDisplay hook, which runs each time a batch of newly completed lines is ready to render. Where one batch stops and the next begins depends on how the text streams, so no particular grouping of lines can be expected.

Two input fields give her a dependable position. `index` counts batches within the message from zero, so `index` equal to `0` marks the first batch, where the header belongs. `final` is `true` on the last batch, and every message has exactly one such batch.